**Q: What data does `/analyze-bond-basis` draw on, and where does it get its basis-trading know-how?**

A: The `/analyze-bond-basis` command in the LSEG Financial Analytics Plugin (in Anthropic's anthropics/financial-services repository) relies on four kinds of LSEG tools: bond future pricing, bond pricing, yield curves and historical data. It refers readers to the plugin's CONNECTORS.md file for the list of available tools. For domain knowledge, the command points to a separate skill named `bond-futures-basis`, which covers basis mechanics and trading strategies. So the command file lays out the workflow and the tool calls, while the `bond-futures-basis` skill is the reference for how the basis works and how it is traded.